For a film festival tool, Claude fills in submission forms, but a person still has to drag each poster image into the form by hand. The developer wants that step automated in TypeScript.

The member that fits is `file_upload` in the browser toolset of the Claude TypeScript SDK (beta, also in Python). It is off by default and needs four things: a driver class that implements `file_upload`, the member enabled in `configs`, a `confirm` callable, and a `filePolicy` (Python: `file_policy`). With no file policy, the SDK refuses every upload that gives a path or a document ID.

```typescript
import { BetaNodeFilePolicy } from "@anthropic-ai/sdk/helpers/beta/toolsets/node";

const browser = new MyBrowser(backend, { // implements file_upload
  configs: { file_upload: { enabled: true } },
  confirm: makeConfirm(), // the app's factory for a confirm callable
  urlPolicy,
  filePolicy: new BetaNodeFilePolicy({
    uploadRoots: ["/task/uploads"],
    downloadDir: "/task/downloads",
    exposeDownloadPaths: false
  })
});
```

This shipped policy protects only a browser that shares a filesystem with the process running the SDK.